Requests from a pottery studio's booking bot fail on the very first call. The developer built `messages` for Claude Haiku 5.5 with the studio's house rules at index zero, as a `role: "system"` entry, and put the customer's question after it.

In the Messages API, a `system` message inside `messages` is a mid-conversation system message. It "carries content" when it holds `text`, `tool_addition` or `tool_removal` blocks (tool changes are in beta). A message that carries content can never be the first entry, and its position is limited by placement rules that return a 400 error when broken. Instructions that apply from the very start go in the top-level `system` field:

```json
{
  "system": "Classes hold eight people. Glazing is on Fridays.",
  "messages": [{"role": "user", "content": "Can I book Saturday?"}]
}
```

In-conversation system messages remain the tool for rules that arise later.